`except Exception as error` sits inside the per-call `for` loop of Anthropic's Python example for async tools on the Claude Messages API. It converts an error from a tool's own code into a failed result for that call. Letting the error escape would lose Claude's current response and the late results already collected from slow calls. Here `first_result` is the application function that runs or starts a tool.

```python
for call in calls:
    if call.name != "wait":
        try:
            first_results.append(first_result(call.name, call.id, call.input))
        except Exception as error:
            first_results.append({"type": "tool_result", "tool_use_id": call.id, "content": f"{type(error).__name__}: {error}", "status": "failed"})
```